Every month Priya, an operations analyst, does one job in two halves. First she collects figures from a shipping carrier's website. Then she opens a separate AI session, explains everything from the start, and asks for a report. She wants the gathering and the writing to be a single request.

Claude Cowork and Claude in Chrome do this together within one conversation. Claude in Chrome is the part that lets Claude read, click and navigate web pages. Priya describes the whole task in Cowork. Claude collects the information and performs any actions in the browser, then brings the results back and builds the report in Cowork. One conversation spans both surfaces, so she doesn't carry data between them. If the carrier's site needs authentication, she logs in through her browser beforehand, and Claude works in that session.